Telling Claude which job was launched is possible even before any outcome exists. When an application defers a slow custom tool call with async tools on the Messages API, available on Claude Opus 4.8 and newer models, its immediate answer can include a short note such as "Started job 12. The tests are still running." That note goes in the `content` field of the running result, the `tool_result` block marked `status: "running"`.

```json
{ "role": "user", "content": [
  { "type": "tool_result", "tool_use_id": "toolu_01", "content": "Started job 12. The tests are still running.", "status": "running" }
] }
```